Before approving a new tool for her department, a marketing director asks her assistant for a plain inventory: what exactly comes with it, and what does each piece do?

For the RocketReach plugin for Claude Code and Cowork, the inventory has five items, as shown under "What's included" on its Claude marketplace listing. The first, `build-list`, assembles filtered lists of people or companies. Two are lookups: `enrich-company` returns a company profile, and `enrich-person` returns an individual's profile with verified contact info. The fourth, `prospect`, turns a plain-English description of an ideal customer into a ranked table of decision-makers. Last is `verify-email`, which checks whether an address the user already has is deliverable. The assistant can therefore report that two components find new people or companies, two look up known ones, and one tests an existing email address.